**Q: I'm porting a loop to PHP that reads a Claude Managed Agents session stream. When is it safe to `break`?**

Watch two status events in the Anthropic PHP SDK's beta Managed Agents stream, and treat them differently. `session.status_terminated` ends the loop every time. `session.status_idle` ends it only after you check the stop reason. If `$event->stopReason->type` is `requires_action`, the session is waiting on your client, for example on a tool approval, so the loop has to keep streaming. Any other stop reason on an idle event lets you leave.

```php
foreach ($stream as $event) {
    // ...handle messages and tool approvals here...
    if ($event->type === 'session.status_terminated') {
        break;
    }
    if ($event->type === 'session.status_idle'
        && $event->stopReason->type !== 'requires_action') {
        break;
    }
}
$stream->close();
```